Whether data integrity could be affected is the question asked when a sponsor's review of financial disclosures turns up a possible conflict of interest. Responses range from monitoring more closely and having data verified independently to removing the investigator from the study or disclosing the conflict to the Institutional Review Board (IRB) and in publications. The IRB may then review and approve, or it may call for further mitigation. Anthropic's clinical-trial-protocol skill sets out these steps as conflict management in Section 10.12 of its preliminary protocols.